**Q: Isn't substantial similarity a single nationwide test in US copyright cases?**

It isn't; the test varies by circuit. The infringement-triage skill in Anthropic's claude-for-legal ip-legal plugin lists the differences in its copyright mode. The Second Circuit uses the ordinary-observer test. The Ninth Circuit uses the extrinsic / intrinsic test under *Krofft* and *Swirsky*. The Fourth, Seventh and Eleventh Circuits have their own variations. The skill tells Claude to apply the relevant circuit's test and flag which one applies. Jurisdiction is one of the skill's intake questions: it asks for the country, circuit or court before walking any factors, with US federal as the default if none is specified.